Retry handlers and background workers are two of the request paths that need their own refusal fallback on Claude Platform. A refusal is a response that a safety classifier declined, and fallback sends the same request to another model. Since a refusal returns HTTP 200, error handlers and automatic retries don't catch it. Any worker or retry code that calls Claude should check `stop_reason` and have fallback in place.